**I asked for leads and the list has dozens of companies, so why would the chat only walk me through ten of them? Seems stingy.**

Ten is a deliberate choice in the output template of the lead-finder skill in Anthropic's Small Business plugin. The template tells Claude to put the top 10 prospects under the heading "Start with these", reasoning that ten is what an owner will actually read before deciding whether the list is any good. The rest are in the attached XLSX spreadsheet. Each entry names the company, its size and location, the signal (a triggering event such as a permit filing) with its date and source, and the contact's name, title and route:

```
1. **<Company>** — <size, location> · <the signal, with date and source>
   <Contact name, title, how to reach them>
```